**Q: What does `resumption_token_invalid` mean? Expired?**

No, expiry gives a different code, `resumption_token_unusable`. In Resumable Messages, a beta feature of the Claude Platform, `resumption_token_invalid` is a 400 `invalid_request_error` that says one of two things about the resumption token you sent: it is malformed, or Anthropic didn't issue it.

The fix is to send the token unchanged. Compare the value in your failing request with the value that arrived at the end of the response, and resend with the token exactly as you received it. You can read the code from `error.details.error_code`.